**Q: We serve a custom model name through an LLM gateway, and Claude Code's task list stays empty. I thought Claude always filled it in?**

Not always. The task-tracking tools (`TaskCreate`, `TaskGet`, `TaskUpdate`, `TaskList`, or `TodoWrite` in their place) are provided by default in two cases:

- You use Opus 4.7, Sonnet 4.6, Haiku 4.5, or an earlier model.
- You work in a background session or a cloud session, on any model.

Everywhere else the tools are off until you opt in, and Claude adds nothing to the task list while it works. A model ID that Claude Code doesn't recognize falls into that group, and a custom model name served through an LLM gateway is one such ID. One way to opt in:

```
CLAUDE_CODE_ENABLE_TODO_TOOLS=1 claude
```